**I inherited a project with notes mentioning Claude Sonnet 4 and Sonnet 4.5 batch costs. What's the status of those two models, and what rate is listed?**

Both are retired, and each has one exception. For Claude Sonnet 4.5 the exception is Amazon Bedrock (bedrock-runtime). For Claude Sonnet 4 it is Claude Models on Google Cloud (Google managed). The two exceptions name different platforms, so keep them straight when you update the notes.

The Message Batches API price table still carries a row for each model, and the figures are identical: $1.50 / MTok input and $7.50 / MTok output, where MTok stands for one million tokens. Claude Sonnet 4.6, which isn't marked as retired, is listed at that same batch rate.